Field descriptions, judge instructions and image quality are where production tuning effort belongs in the Claude Cookbook content moderation pipeline. Given a ruleset and a set of fields, the rule engine reaches its verdict without calling a model. An accuracy test on labeled samples thus ends up testing the single nondeterministic stage, which is extraction: the Claude call that reads each submission and reports its fields.